**Q: Is a self-referencing `$ref` banned in tool schemas?**

My folder tool nests folders inside folders through `$ref`, and I got a 400. I assume Claude tools can't be recursive at all.

**A:** They can be, for direct tool calling. The restriction on the Claude API concerns programmatic tool calling, where Claude invokes the tool from code in the code execution container. A custom tool whose `input_schema` has a reference cycle can't be enabled for that mode. The trigger is a code execution version in its caller list:

```json
"allowed_callers": ["code_execution_20260120"]
```

With a recursive schema, that setting fails the request with a `400 invalid_request_error`, and the message contains `Circular $ref detected`. The identical schema is accepted when the tool is called directly. You can keep the tool direct-only or remove the cycle.